**Simple types or full JSON Schema for an Agent SDK custom tool**

Enums, ranges, optional fields and nested objects call for a full JSON Schema dict when defining a custom tool in Python with the Claude Agent SDK. Parameters that only need a name and a type can be written as a short dict, and the Agent SDK turns it into JSON Schema:

```python
{"latitude": float}
```

Either kind of dict is passed as the `input_schema` argument of the `@tool` decorator.